**Q: I assumed the SDK's refusal middleware was the best choice for everyone using Claude. Is there any reason not to use it?**

There are two. Client-side fallback (beta) is the SDK middleware that retries a refused Messages API request on another model, and that retry is a second request. Server-side fallback, where the API does the retrying, needs only one request, so it's the preferred option whenever it's available to you.

The other case is when you call the Claude API directly over HTTP or need custom retry logic. Then you write the retry yourself and use fallback credit, the mechanism that keeps a cached conversation from being billed as a second cache write on the retry.